A recruiter for a state agency has had a vacancy open for months. The job is to maintain the old benefits programs, and almost no applicant can read the language they are written in. She wonders whether the shortage is local or general.

Anthropic's article on COBOL modernization describes it as a broad trend: the number of people who understand COBOL shrinks every year. It gives three causes. The developers who built these systems retired years ago, and their institutional knowledge left with them. Production code has been modified repeatedly over decades while the documentation failed to keep up. Few replacements are being trained, since COBOL is taught at only a handful of universities. The article adds that finding engineers who can read COBOL gets harder every quarter.